**Locating a Submit button on a scaled form**

You want to know where the Submit button sits on a 1075×1520 form image that you reduced to 924×1307 for a standard-tier Claude model. Ask: "Return the click point for the Submit button as `[x, y]` in pixel coordinates." The answer refers to your 924×1307 file with no adjustment. Fractions come from dividing x by 924 and y by 1307; the original 1520 and the padded 1316 are both wrong divisors for y. Extending the file to 924×1316 yourself is unnecessary, because Claude adds padding and the origin stays put. These steps complete the pre-resize approach.